The S3 bucket built by the EFS customer-owned storage setup file (Enterprise Frontier Safeguards, in beta) comes with these settings:

- Versioning is on.
- Default encryption uses the bucket's KMS key, named by its key ARN, and S3 Bucket Key is on.
- Public access is blocked.
- ACLs are off, through `BucketOwnerEnforced`.
- S3 Object Lock is off.

The bucket holds a Claude workspace's Sealed Safety Data in your own AWS account.